**Q: I thought Claude Code's simple mode was Bash only, with no way to edit files directly, but that it still read my CLAUDE.md. Do I have that right?**

Neither part holds as of Claude Code 2.1.50. Simple mode, controlled by `CLAUDE_CODE_SIMPLE`, changed in two consecutive releases. In version 2.1.49 it gained the file edit tool in addition to the Bash tool, allowing direct file editing in simple mode. In version 2.1.50 it also began disabling MCP tools, attachments, hooks and CLAUDE.md file loading, for what the changelog calls "a fully minimal experience." After those two releases, simple mode can edit files directly and does not load CLAUDE.md files.